An interactive-fiction studio has two released games and one in planning. The oldest title runs its narrator on Claude Fable 5, the sequel uses Claude Fable 5.1, and the lead programmer must choose a model for the third game while checking that the first two still have theirs.

Claude Platform serves three Fable versions:

- `claude-fable-5-2` is Claude Fable 5.2.
- `claude-fable-5-1` is Claude Fable 5.1, the previous version.
- `claude-fable-5` is Claude Fable 5, the older version.

Since the two earlier versions are still served, the released games can keep sending `claude-fable-5` and `claude-fable-5-1`. The game in planning is new work, and `claude-fable-5-2` is the preferred version for that. When teammates say just "fable", the name resolves to `claude-fable-5-2`, while "fable 5" with a bare major number means `claude-fable-5`.